`mailprobe` is the skill included in the MailProbe plugin, which is listed in the Claude marketplace, and its purpose is verifying email addresses with the MailProbe tools. Its description states when to use it. One case is a user asking whether an email address exists or can receive mail. Another is a user who wants a mailing list, a file of contacts or sign-up addresses cleaned.